A model request from Claude Code can reach the provider carrying the organization's credential, after the developer behind it has been authenticated and the organization's access and budget rules have been applied. This is what happens when Claude Code runs through a gateway: Claude Code sends each model request to that organization-run proxy, and the proxy does the checking and the forwarding.